One version of a harness puts its cache breakpoint on a tool definition, and the next version deletes it there and sets a new one on a later message. For conversations that span both versions, the thinking blocks sent back to the Claude API remain valid. Under preserved thinking, the prefix check looks for changes in the conversation before each replayed block, and it ignores the addition, movement and removal of `cache_control` markers wherever they occur.